# Bug hunt: a shortened Inference hooks server in Python

Someone trimmed the allow-all starter for Inference hooks (available only to Claude Enterprise organizations) and marked it ready for enforcement. An AI security server like this one answers Anthropic's `POST` requests with a verdict. Find the problems before reading on.

```python
from http.server import BaseHTTPRequestHandler, ThreadingHTTPServer


class VerdictHandler(BaseHTTPRequestHandler):
    def do_POST(self):
        if self.headers.get("User-Agent") != "anthropic-dlp":
            return
        self.send_response(200)
        self.end_headers()
        self.wfile.write(b"allow")


ThreadingHTTPServer(("", 8000), VerdictHandler).serve_forever()
```

**1. The header value is wrong.** Anthropic sends `User-Agent: anthropic-dlp/1`. The other two fixed headers are `Content-Type: application/json` and `Accept-Encoding: identity`, and the administrator's custom request headers come along with them.

**2. The verdict is not JSON.** An allow is HTTP 200 with the body `{"action": "allow"}`.

**3. The body is never read.** Transcripts can run to megabytes, and the handler should drain them.

**4. `protocol_version` is gone.** Setting it to `"HTTP/1.1"` keeps the connection open between verdicts.

The repaired class:

```python
class VerdictHandler(BaseHTTPRequestHandler):
    protocol_version = "HTTP/1.1"

    def do_POST(self):
        self.rfile.read(int(self.headers.get("Content-Length", 0)))
        verdict = b'{"action": "allow"}'
        self.send_response(200)
        self.send_header("Content-Type", "application/json")
        self.send_header("Content-Length", str(len(verdict)))
        self.end_headers()
        self.wfile.write(verdict)
```

**5. It isn't ready to enforce.** Neither version verifies a signature, so unsigned requests are accepted like signed ones. Signature verification has to be added first.

**6. Port 8000 needs a front.** The server must be exposed at a public `https://` URL, for instance behind a TLS-terminating reverse proxy on a host you control. A reverse-tunnel service is not an option.